**Ops wants to "repair" some live chats from last week's backup, which still has thinking blocks we've since removed. More reasoning in context can only help Claude Sonnet 5.5, surely?**

Leave those blocks out. Claude Sonnet 5.5 is a model with preserved thinking: each `thinking` block carries a `signature` recording the conversation that produced it, and the Claude API requires a match when the block comes back. Any thinking the model produced after your removal was produced while those blocks were absent. Putting a removed block back invalidates all of that newer thinking, so the repair would cost these chats their more recent reasoning. Treat a removal as permanent, and make sure that a restore yields the history as it stood after the removal.